Recovering from plugin eval runs that ended on an API error in Claude Code takes three steps: locate every affected run's error, fix the cause that the error names, and rerun `claude plugin eval`. In normal terminal output, read the text following `error:` at the end of that run's progress line. When the suite was run with `--json`, check `cases[].arms.with[].error` for runs with the plugin loaded and `cases[].arms.without[].error` for the no-plugin baseline runs.